**Is `public_repo` enough for a Claude Managed Agents agent that files issues and also opens pull requests?**

It covers only part of that. For GitHub tokens used with Claude Managed Agents (beta), creating pull requests requires the `repo` scope. The required scopes by action are:

- Cloning a private repository: `repo`
- Creating a pull request: `repo`
- Reading issues: `repo` for private repositories, or `public_repo`
- Creating issues: `repo` for private repositories, or `public_repo`

An agent limited to reading and filing issues on a public project can run on `public_repo`. Once pull requests or private repositories are involved, the token needs `repo`. Grant only the minimum that the agent's actions require, and prefer a fine-grained personal access token over one with broad access to your account.